After rolling out the Claude app to Macs, a Team or Enterprise administrator may want to control whether it updates automatically, or to configure its extensions and its MCP (Model Context Protocol) servers. Settings such as these can be configured for Claude Desktop, and Anthropic's Help Center groups the instructions for them under the name Enterprise Configuration.